A developer builds a site-inspection assistant on the Claude API, and inspectors add large photos throughout a long session. Her workaround is to delete the oldest photos from the conversation so requests stay under the size cap.

The Files API fits this case. The Claude API has a 32 MB request size limit, and images returned as tool results accumulate in the conversation, so requests grow as the history does. For conversations that accumulate many large images, the Files API keeps request payloads small regardless of history length.

The Claude Cookbook zoom tool, which crops and magnifies image regions when Claude asks, faces the same limit. It returns crops as JPEG rather than PNG because a few full-budget PNG crops of a detailed chart can exceed 32 MB, and it points to the Files API for conversations holding many large images.